Under-pruning is what optimistic cost projections cause in the model × effort cost walk, the eval-driven search across Claude model tiers and effort levels. The walk probes only cells (tier and effort pairs) projected to cost less than the current passing cell, so a projection that reads too cheap keeps a cell in play that should have been set aside. Early projections ran about 2× optimistic in one measured program. Cell costs are therefore not projected from priors alone.